**Binding the MCP Inspector to a non-loopback address**

Moving the MCP Inspector web client off its default `127.0.0.1` widens access to a backend that spawns processes, and the Inspector treats two cases differently. Choosing one particular non-loopback address is permitted with no extra setting, as it counts as one intentional exposure. Listening on every interface through `HOST=0.0.0.0` exposes them all together, and the Inspector refuses to do so until `DANGEROUSLY_BIND_ALL_INTERFACES` is set to `true`.